**"Generate an AI policy" (Claude Academy use case)**

"Generate an AI policy" is a Claude Academy use case for nonprofits, estimated at 15 minutes. It shows how to have Claude write an AI usage policy specific to one organization. The policy covers data privacy, appropriate use cases, staff guidelines and ethical considerations, and it is tailored to the nonprofit's mission and to its need to protect beneficiaries, meaning the people it serves. Legal counsel should review the draft before the board adopts it.